A failed rollout is urgent even while the old self-hosted Claude Managed Agents servers are still up on Kubernetes. Their previous settings last only until they restart. So once Helm has applied a settings change and you have restarted the servers with `kubectl -n cma-server rollout restart deployment -l anthropic.com/role=server`, confirm that the new ones started and repair any problem immediately. The confirming command is:

```bash
kubectl -n cma-server rollout status deployment -l anthropic.com/role=server --timeout=5m
```